**Q: Why wouldn't the pre-meeting prep in Claude for Financial Advisors just pull in a good article from the web to round out a talking point?**

The `pre-meeting` skill tells Claude to write the prep only from the systems the skill names and what the advisor provides. On its own initiative, Claude is not to use web results, fetched pages, or articles, analyst notes or studies it remembers to add to, fill out or check the document. The skill's reasoning is that a web result is often wrong or lacks the context to help an advisor, and that unvetted content which sways a client's decision is a liability that a vetted provider's content is not. The limit covers Claude's initiative only; an advisor can still ask for a search.